**I assumed that granting access to the inference profile ARNs was enough for Claude apps gateway's task role on AWS. Why is Bedrock still denying requests?**

One ARN family isn't enough. The IAM policy on the gateway's task role has to cover both the inference-profile ARNs and the foundation-model ARNs. When either family is missing, Amazon Bedrock requests through Claude apps gateway return `403 AccessDeniedException`.

Grant these two actions on both families:

- `bedrock:InvokeModel`
- `bedrock:InvokeModelWithResponseStream`

If the policy is already complete, the same 403 has two other possible causes: the account hasn't submitted Anthropic's one-time use case form in the Bedrock console's Model catalog, or the automatic AWS Marketplace subscription triggered by the account's first invoke is still in progress.